**Local and remote sessions compared in Anthropic's Compliance API**

Anthropic's Compliance API exposes two kinds of session under `/v1/compliance/apps/sessions`: local and remote. Remote sessions are Cowork sessions that run in Anthropic-managed cloud environments.

| | Local sessions | Remote sessions |
|---|---|---|
| List | `GET /v1/compliance/apps/sessions/local` | `GET /v1/compliance/apps/sessions/remote` |
| Scope of the list | The organizations the key may read | The organizations the key may read |
| Identifier | `local_session_id` | `claude_remote_session_id` |
| Transcript | `GET /v1/compliance/apps/sessions/local/{local_session_id}/messages` | `GET /v1/compliance/apps/sessions/remote/{claude_remote_session_id}/messages` |

The two list endpoints have the same reach: each returns sessions across the organizations that the key may read.

On the local side, `GET /v1/compliance/apps/sessions/local/{local_session_id}` retrieves one session. Its transcript comes from the `/messages` path and is ordered oldest-first by default.

On the remote side, the transcript has defined inclusions and exclusions. It contains user prompts, assistant responses, and tool calls and results. It does not contain thinking blocks or images.

The remote transcript also has a rule for text that Claude's apps add to a user's message. Some notes for the assistant, which the apps add without showing them to the user, are withheld. A withheld note still leaves a trace, because its `text` block is returned empty and carries `added_as_context: true`. The withholding covers only some of the added material, and other added text is returned in full.